Teaching assistants for a university data-science course hand out interactive lab files whose first cell installs packages and whose later cells call Claude. The course repository is moving from the 0.x `anthropic` Python SDK to 1.x, and the lab files look like dense JSON when opened as text.

Notebooks inside the upgrade's scope get edited like any other code. An `.ipynb` file stores each cell's source as strings in JSON, so a literal text search matches inside those cell sources:

```bash
rg -n -F -g '*.ipynb' -e '%pip install' -e 'completions.create' -e 'import httpx'
```

The edits are made to the source strings themselves. That includes `%pip install` lines, where the `anthropic` requirement is updated alongside the code that uses it. The notebook's JSON has to remain valid afterwards, so quotes and commas around each edited string need care.